**I'm new to this. What has to be true of a person's account before they can use Claude in Excel, Word, or PowerPoint at our agency?**

The Claude for Microsoft 365 add-in, in early access in Claude for Government, signs people in to their Claude for Government accounts, so each person needs an account set up there. Two things are required for every user: a routing rule in Claude for Government that covers them, and a seat tier with at least one model enabled. Your agency's Claude for Government administrators take care of both. If you are the Microsoft 365 administrator deploying the add-in, confirm with them that both are in place before you upload the manifest.